# Design note: persistence for a multi-session agent on the Claude API

**Goal.** The agent's work spans many sessions, and each new session must recover its state.

**Mechanism.** We use the memory tool (`memory_20250818`), which works on external storage across context windows and solves cross-session persistence. We accept two costs. Each read and write is an extra tool call, and memory is only as useful as what the agent decided to write down.

**Reference design.** Claude Code runs compaction (summarizing a long conversation) next to two memory systems that complement each other. In CLAUDE.md files, which are checked into source control, the developer sets out rules and instructions: coding standards, project architecture, workflows. Auto memory is written by Claude itself and holds what it learned, for example build commands, debugging insights and preferences picked up from corrections. One form is authored by the user and the other by the model, which shows that memory for one agent can take more than one shape.

**Session structure.** Since the value of memory depends on what gets saved, we seed it deliberately. A dedicated first session, the initializer, does no substantive work and instead creates these artifacts in `/memories`:

- a progress log
- a feature checklist
- references to any setup scripts

Later sessions open by reading the artifacts. They all share one layout, so no session has to devise its own organization.

**Client-side duties.** Our storage code tracks file sizes to prevent unbounded growth and validates paths against path traversal. We will also consider clearing out files that have not been accessed for an extended time.

**Out of scope.** Memory gives no help with context growth inside a session; compaction and tool-result clearing address that.